A portfolio manager with ten minutes before a meeting opens a post-results note and wants to jump straight to the price reasoning. If the note follows the earnings-analysis skill in Anthropic's anthropics/financial-services repository, the layout tells him where to look. The skill orders the earnings update report this way:

- Page 1: earnings summary and quick takeaways
- Pages 2-3: detailed results analysis
- Pages 4-5: key metrics and guidance
- Pages 6-7: updated investment thesis
- Pages 8-10: valuation and estimates
- Pages 11-12: appendix, if needed

He can read Page 1 for the headline and then turn to Pages 8-10 for valuation and estimates. A report without Pages 11-12 is still within the layout, because the appendix is added only when it is needed and the report is meant to run 8-12 pages.